Five 400 codes from the IP allowlist endpoints of the Claude Admin API (beta) concern list contents or organization type. `ip_allowlist_duplicate_range` means two entries are the same network; keep one for the network in `ip_range`. `ip_allowlist_range_too_broad` means an added range is too broad; split the one in `ip_range`. `ip_allowlist_too_many_ranges` calls for removing or combining ranges, and `ip_allowlist_too_many_changes` calls for several requests. `organization_type_not_supported` means the endpoints don't serve that organization type, for example one no longer on Claude Enterprise.